**Archive Session with curl on the Claude API**

The Archive Session endpoint of the Managed Agents beta is called on the Claude API at `api.anthropic.com` with an empty POST. The request has no body, and the example declares `Content-Length: 0`. The API key travels as a bearer token in the `Authorization` header, and `$SESSION_ID` holds the ID of the session to archive.

```bash
curl https://api.anthropic.com/v1/sessions/$SESSION_ID/archive \
    -X POST \
    -H 'Content-Length: 0' \
    -H 'anthropic-version: 2026-10-21' \
    -H 'anthropic-beta: managed-agents-2026-04-01' \
    -H "Authorization: Bearer $ANTHROPIC_API_KEY"
```